**Q: Sarek samplesheet: how do I mark tumor versus normal?**

Use the `status` column. The `nextflow-development` skill in Anthropic's Bio-Research plugin gives the samplesheet for nf-core `sarek`, its variant-calling pipeline, six columns: `patient`, `sample`, `lane`, `fastq_1`, `fastq_2` and `status`. Its example looks like this:

```csv
patient,sample,lane,fastq_1,fastq_2,status
patient1,tumor,L001,/abs/path/tumor_R1.fq.gz,/abs/path/tumor_R2.fq.gz,1
patient1,normal,L001,/abs/path/normal_R1.fq.gz,/abs/path/normal_R2.fq.gz,0
```

Here the tumor sample carries status 1 and the normal sample carries status 0. The two rows share the same `patient` value, `patient1`, so both samples are listed under one patient, each with its own pair of FASTQ files.